**`permission_policy` slots that accept `auto`**

`permission_policy` accepts `{"type": "auto"}`, the server-evaluated policy of Claude Managed Agents, everywhere the field is accepted: a toolset's `default_config`, an individual `configs` entry, and a custom tool. Both toolset kinds support it, `agent_toolset_20260401` for the built-in tools and `mcp_toolset` for tools from an MCP server. Take care with the second kind, where `auto` lets calls to a third-party service run with no one reviewing them.

```json
{ "type": "agent_toolset_20260401", "default_config": { "permission_policy": { "type": "auto" } } }
```